**Q: Claude Agent SDK for Python repo: the tests are pytest, right? And can I run a single file instead of the whole suite?**

Yes on both counts. The CLAUDE.md file in anthropics/claude-agent-sdk-python runs the tests with pytest, invoked as a Python module. Pointing it at the `tests/` directory runs all of the tests, and naming one file runs only that file. The example that CLAUDE.md uses for a specific test file is `tests/test_client.py`.

```bash
# Run all tests
python -m pytest tests/

# Run specific test file
python -m pytest tests/test_client.py
```

To run a different test file, put its path where `tests/test_client.py` appears in the second command.